**Q: I want my first-semester students doing nearly everything themselves. What does the `teach` setting change in the legal-clinic memo skill?**

With `pedagogy_posture` set to `teach` in your supervisor guide, the `memo` skill in the legal-clinic plugin of Anthropic's anthropics/claude-for-legal repository tells Claude not to produce the framework or the scaffold content. The student is asked to frame the issues, state the rules from their research and do the application. Claude's instructions are to give feedback and ask leading questions when the student is stuck. A model rule statement or model application paragraph appears only after two attempts, and only for the section where the student is stuck. The skill also has Claude track what the student got right and wrong so you can see progress.